**Reference card: PDF text extraction before a Claude legal summary**

Anthropic's workflow for summarizing legal documents with Claude starts outside the API call, with two jobs: extract the text from the PDF, then clean it. Its examples use one extraction library per SDK language.

| Language | Library |
| --- | --- |
| C# | `PdfPig` |
| Go | `github.com/ledongthuc/pdf` |
| Java | `org.apache.pdfbox:pdfbox` |
| PHP | `smalot/pdfparser` |
| Python | `pypdf` |
| Ruby | `pdf-reader` |
| Rust | `pdf-extract` |
| TypeScript | `pdf-parse` |

**Sequence in Python**

```python
url = url.replace(" ", "%20")
response = requests.get(url)
pdf_file = BytesIO(response.content)
document_text = get_llm_text(pdf_file)
```

The first line encodes spaces in the address. The next two fetch the file and wrap its bytes so that it is read from memory. The helper `get_llm_text()` then does the extraction and two regular-expression passes, page numbers first and whitespace second:

```python
def get_llm_text(pdf_file):
    reader = pypdf.PdfReader(pdf_file)
    text = "\n".join([page.extract_text() for page in reader.pages])
    text = re.sub(r"\n\s*\d+\s*\n", "\n", text)  # page numbers
    text = re.sub(r"\s+", " ", text)  # extra whitespace
    return text
```

**Sizing the result**

Once you hold the cleaned string, its character count gives a rough idea of input size. When Anthropic ran its example prompt on a sample sublease agreement, the request took about 105,000 input tokens on both Claude Opus 5.5 and Claude Haiku 5.5. That equals roughly 1 token for every 2.8 characters, and Anthropic applies this rate when it estimates costs for agreements of 300,000 characters. The rate reflects that single sample request.